**Instructions that travel with every message to Claude**

A message typed into a chat with Claude never arrives alone. Built-in standing instructions accompany it, and they do so for every message in every chat because they belong to Claude's context. Their author is Anthropic, which separates them from the global instructions that users write themselves. Since they are always present, they also occupy room in the context window of each chat. This built-in set of standing instructions is called Claude's system prompt.